**An analyst asks:** The Claude Compliance API refused my project filter, so I pulled all remote sessions and grouped them by project myself. Can I report those numbers as the full count per project?

**Answer:** Don't treat them as complete. Your approach is the right fallback when `GET /v1/compliance/apps/sessions/remote` rejects `project_ids[]` because an ID belongs to a classic project (the filter takes only projects in the new projects experience), or because the named projects together hold more than 5,000 sessions. You list without the filter and match on `claude_project_id`, which names each session's project.

The catch is that the list without the filter leaves out some sessions, so your groups can be short. If the rejection was about the 5,000-session total across several projects, sending fewer projects is the other fix and keeps the filter.